**Rejected or silently accepted under HIPAA readiness**

Status codes are an unreliable guide to HIPAA coverage on Claude's `/v1/messages` endpoint. Consider two requests from an organization with HIPAA readiness enabled, each using a feature that isn't HIPAA eligible. One fails with a 400 error, and the other is processed without being blocked. The failing request carries `thinking-display-titles-2026-12-01`, the beta header for thinking titles. The request that passes includes the `browser` toolset, which is the browser use tool, and it remains uncovered despite succeeding.